At a large software vendor, the sales staff complain that the all-staff recap is one long list dominated by engineering news. Kwame, who edits it, wants a way to organize it so that each part of the business shows up.

The company newsletter guide in the internal-comms skill of Anthropic's anthropics/skills GitHub repository assumes a pretty big company, 1000+ people, with a variety of teams and initiatives. For that reason it advises Claude to try breaking the update into sections of similar things and to make sure the different areas of the company are highlighted well.

It suggests clusters such as {product development, go to market, finance}, {recruiting, execution, vision} or {external news, internal news}. Kwame could take the first cluster, which gives go-to-market news a section beside product development and finance.